**Where do I control what Claude can see and do in our Microsoft 365 tenant? I'm new to administering Claude Desktop and we use the local connector.**

You set it in the connector's `managedMcpServers` entry. That entry is where an administrator decides what Claude can read and change through the local Microsoft 365 connector for Claude Desktop, and it gives you three controls:

- Change the read scopes, which are the Microsoft Graph permissions that determine what Claude can read.
- Grant write scopes, which let Claude make changes.
- Block content by sensitivity label.

Scopes go in the entry's `scope` field, which is labeled **Access** in the admin console and the in-app configuration window. Labels go in a `sensitivityLabels` list. These instructions apply to the local connector, and write actions on the remote connector are covered by separate instructions.